**Q: Just confirming: the DSMB in the example wording of the clinical-trial-protocol skill's FDA/NIH template meets at least semiannually?**

Correct. The example text for Section 10.1.6 of `FDA-Clinical-Protocol-Template.md`, in the anthropics/healthcare repository, says the Data and Safety Monitoring Board (DSMB) "will meet at least semiannually to assess safety and efficacy data on each arm of the study." The same passage describes the membership. The board is composed of individuals with the appropriate expertise, which the writer lists in a placeholder. Members should be independent from the study conduct and free of conflict of interest, or measures should be in place to minimize perceived conflict of interest. This wording is a guide to be customized as needed.